`client.files.download` in the Anthropic Python SDK fetches a file through the Files API by its ID, including files generated by the Claude API's code execution tool. The returned object has a `write_to_file` method, and `client.files.retrieve_metadata` supplies the filename to write to. Here `client` is an `anthropic.Anthropic()` instance and `file_id` comes from the code execution tool result:

```python
file_metadata = client.files.retrieve_metadata(file_id)
file_content = client.files.download(file_id)
file_content.write_to_file(file_metadata.filename)
```